Preferred browser is a toggle in Settings > Cowork that lets each user pick which browser Claude uses for web tasks in Claude Cowork. It matters when a Team or Enterprise organization has turned on both the built-in browser (Claude's own browser in the desktop app) and the Claude in Chrome extension. People who already use Claude in Chrome keep it as their preference. People who don't have the extension get the built-in browser.